Memory use creeps upward in a long-running Python worker that relays an agent's auction-lot descriptions to a catalogue editor. Its dictionary of half-written replies is cleaned only when a finished reply shows up, and failed turns leave entries behind.

A Claude Managed Agents preview (beta, header `managed-agents-2026-04-01`) can end in two ways, and the worker handles just one. Normally the buffered `agent.message` replaces the preview. If the turn errors or is interrupted, that event might never arrive, but `span.model_request_end` still does, and it means no more deltas are coming. With `previews` holding snapshots by event ID:

```python
match event.type:
    case "agent.message":
        preview = accumulate_managed_agents_event(
            previews.pop(event.id, None), event
        )
    case "span.model_request_end":
        for event_id in previews:
            print(f"closing preview for {event_id}")
        previews.clear()
```

`accumulate_managed_agents_event` is the Python SDK's accumulator helper. Text from a preview closed without its buffered event must never be treated as final.